**Pulling metric data and managing segments while talking to Claude**

"Pull metric data, create and manage segments and calculated metrics, and get instant answers directly in the conversation." This sentence comes from a listing in the Claude marketplace and describes work done within a Claude conversation: fetching metric data, creating and managing segments and calculated metrics, and receiving answers there. The plugin for which the listing makes this claim is Adobe Customer Journey Analytics.